**A reasoning switch that these models don't need**

A developer maintains a budgeting assistant for small restaurants. His design sketch includes a home-made switch that decides, per question, whether the model gets to think before replying. He is evaluating highly capable Claude models for the harder forecasting questions.

For the models he is considering, adaptive thinking, the thinking feature they use, is always on. That holds for these three:

- Claude Opus 5.6 (`claude-opus-5-6`)
- Claude Fable 5.2 (`claude-fable-5-2`)
- Claude Mythos 5.2 (`claude-mythos-5-2`), available only to organizations verified through Anthropic's verification programs

All three suit the capability-first approach, which starts with a highly capable model and then optimizes for efficiency. He drops the on/off switch from the design. To gain efficiency after starting on Claude Opus 5.6, he tries a lower effort level, the parameter that trades intelligence for speed and cost, or a more efficient model.